**Adding video conferencing without designing the interface**

A developer who has to put video conferencing into a web app quickly can skip writing the interface by hand and use components that Zoom has already built. These components make up the Zoom Video SDK UI Toolkit. According to the Zoom plugin for Claude, a partner-built plugin in Anthropic's knowledge-work-plugins repository on GitHub, what the toolkit supplies is complete, ready for production and usable across frameworks.